The Zoom plugin, kept at `partner-built/zoom-plugin` in Anthropic's knowledge-work-plugins GitHub repository, is a Claude plugin for planning, building and debugging Zoom integrations. Its rest-api skill includes a reference file, `skills/rest-api/references/environment-variables.md`, titled "Zoom REST API Environment Variables". That file names five standard `.env` keys for integrations built on the Zoom REST API:

```
ZOOM_CLIENT_ID
ZOOM_CLIENT_SECRET
ZOOM_ACCOUNT_ID
ZOOM_REDIRECT_URI
ZOOM_WEBHOOK_SECRET
```

For every key, a table gives whether it is required, what it is used for and where in Zoom Marketplace the value is found.